Gabriel once tagged a plugin release with uncommitted edits lying around and two different version numbers in two files. Since then he has kept a paper checklist taped to his monitor for releasing his team's Claude Code plugin.

The `claude plugin tag` command runs those checks for him before it creates a release tag:

* It validates the plugin.
* It confirms that `plugin.json` and the marketplace entry agree on the version. This check applies when the plugin directory is inside a marketplace checkout.
* It requires a clean working tree under the plugin directory.
* It refuses to proceed if the tag already exists.

Gabriel commits his changes under the plugin directory, lines up the two version numbers, and runs `claude plugin tag --push` from that directory with an `origin` remote configured.